Checking an MCP tunnel in Claude Enterprise means running a few commands against the tunnel stack, the software you deploy to carry requests between Anthropic and your MCP server. The commands are run on each install of that stack. Their output separates three possible sources of a failure: the connection, the certificate, or the MCP server itself.